The `/hookify:list` command in the hookify plugin (Anthropic's claude-plugins-official repository) includes a sample table of three rules, each with a different event value and a regex pattern. The `bash` rule uses `rm\s+-rf`, the `file` rule uses `console\.log\(`, and the `stop` rule, shown as disabled, uses `.*`.

```
| Name | Enabled | Event | Pattern | File |
|---|---|---|---|---|
| warn-dangerous-rm | ✅ Yes | bash | rm\s+-rf | hookify.dangerous-rm.local.md |
| warn-console-log | ✅ Yes | file | console\.log\( | hookify.console-log.local.md |
| check-tests | ❌ No | stop | .* | hookify.require-tests.local.md |
```